**Design note: who can see and do what when a legal team uses Claude**

Access in a legal team's Claude setup is determined in three places, and each follows its own rule.

**Connected tools.** A connector links Claude to a tool such as a document system. Within that tool, Claude works through the account of the person using it and therefore holds the same access that person holds. For actions, as opposed to reading, the user's permission setting matters: depending on it, Claude requests approval first. Sending a document for signature is one such action.

**Shared projects.** A project bundles reusable files and instructions, for example an NDA playbook with its fallback clauses. Team and Enterprise plans allow sharing it with other reviewers so that everyone reviews from identical files. This leads to two design choices.

The first concerns roles. Can edit carries more than the ability to change files, since editors can also alter who has access to the project. It therefore belongs with the playbook's maintainers.

The second concerns contents. Every person the project is shared with can open its files. Standing material such as the playbook and form NDA fits there, while a counterparty's draft should be attached to the individual chat where it is reviewed and left out of the project files.

**Model training.** For Claude Team and Enterprise plans, Anthropic's commercial terms provide that customer content is not used to train its models by default.